The `effort` parameter is the developer's control over thinking depth on Claude Sonnet 5. This model runs adaptive thinking by default, which means the model itself chooses how much to think, with `effort` steering that choice. When no level is specified, the value is `high` on the Claude API, and it is also `high` in Claude Code. A level can be chosen separately for each workload.